Ana set up several recurring tasks in Claude Code to watch builds and tidy up tickets, and her token use has climbed. She suspects one of them is running too often or talking too much, but she can't tell which.

Claude Code 2.1.243 added a Loops breakdown to `/usage` for this. For each `/loop` task, it shows the run count, total tokens, tokens per run and the last run, so runaway or chatty loops are easy to spot. A high run count points Ana to a loop that fires often, and a high tokens-per-run figure points to a chatty one.

The same release also quieted the terminal. When a `/loop` wakes up several times in a row and Claude has nothing to do, those wake-ups fold into a single line instead of each being printed.